**Q: I'm matching on the name `ListMcpResources` in my Python Agent SDK code and never get a hit. What's the real name, and can the listing be limited to one server?**

The tool name has a suffix: it's `ListMcpResourcesTool`. That is the tool that lists the resources your MCP servers provide, and it's the string to match on in the Python Agent SDK. Narrowing the results is supported through one optional input, `server`, which takes a server name and filters the resources by it. The input shape is:

```python
{
    "server": str | None  # Optional server name to filter resources by
}
```

The field is optional, so a call may arrive without a server name.